# Support ticket: "The new key works, but I get nothing back"

**Reported:** I want Security posture activities in our SIEM (security information and event management system). My call to the Claude Compliance API Activity Feed succeeds, and `data` is an empty array. Is my key wrong?

```bash
curl --fail-with-body -sS -G \
  "https://api.anthropic.com/v1/compliance/activities" \
  -H "x-api-key: $ANTHROPIC_COMPLIANCE_ACCESS_KEY" \
  -H "anthropic-version: 2026-10-21" \
  --data-urlencode "activity_types[]=org_security_control_attestation_updated"
```

**Reply:** Start with the credential. This read takes a Compliance Access Key that covers your organization and carries one of two scopes, `read:compliance_activities` or `read:org_audit`. Either is enough. Your headers are right: the key goes in `x-api-key`, next to `anthropic-version: 2026-10-21`.

Your filter is also right. `org_security_control_attestation_updated` is the type of Security posture activities, and passing it in `activity_types[]` excludes every other kind of activity. A busy organization can therefore still see zero results here.

An empty `data` array is a valid answer. These activities describe attestations, which are statements that people record about a security control. Until somebody makes or changes one, there is nothing to return. The feed also holds only changes made since it began recording these activities for your organization, so earlier attestation changes will not appear.

To confirm the setup:

1. Verify that your organization is one that has Security posture activities.
2. Ask a colleague to attest to a control.
3. Wait a while, then send the same request again.

**Follow-up from reporter:** A teammate attested to a control, and a later request returned one activity. Closing.